**New here: I added the bash tool to my Claude API request and no command ever ran**

*The response has a `tool_use` block with `ls -la` in it, and that's all. I expected a directory listing from Anthropic's servers.*

That response is the expected one. The bash tool (`bash_20250124`) and the text editor tool (`text_editor_20250728`) are client-executed. Claude returns a `tool_use` block describing the action it wants, your application performs that action locally, and you send the outcome back in a `tool_result` block. The API itself never runs the command or edits the file.

Anthropic also hosts no sandbox for client-side tools. If the commands are to be isolated, the isolation is yours to host, for example a container or a virtual machine. Set it up before running anything, since commands are untrusted model output.